**What does an Idira SWA SPIFFE ID look like? I need one for a Claude federation rule.**

A SPIFFE ID, the identity name that Idira Secure Workload Access (SWA) assigns, is built from your node group's template. The default differs by environment.

On Kubernetes:

```text
spiffe://<trust-domain>/<node-group>/ns/<namespace>/sa/<service-account>
```

On Unix hosts:

```text
spiffe://<trust-domain>/<node-group>/workload/<identifier>
```

Replace each placeholder with your own value. A completed Kubernetes ID looks like `spiffe://prod.example.com/k8s-nodegroup/ns/my-namespace/sa/my-service-account`. These two forms are only the defaults, so a node group with a custom template produces a different shape. The filled-in ID goes in the `subject_prefix` of the Workload Identity Federation rule for the Claude API.